Two teams at a game studio want Claude to use their MCP servers. The player-support team has set up nothing yet and wants one install to do everything. The analytics team already created a tunnel in the Claude Console and does not want a new one.

Both can use the Anthropic Helm chart for MCP tunnels on Claude Platform (research preview) with programmatic access, where the chart's setup component authenticates through Workload Identity Federation. The `tunnel.id` key in `values.yaml` decides the behavior. Player support leaves it empty, and the setup hook creates a tunnel during install:

```yaml
tunnel:
  id: ""
```

Analytics records the ID of its Console-created tunnel, which has the form `tnl_...`, and sets it so that the chart attaches to that tunnel:

```yaml
tunnel:
  id: "tnl_..."
```